**Q: How do I remove an external key config from my organization in the Claude API, and what comes back when I do?**

Call Delete External Key, one of the Claude API's beta organization endpoints, with the config's ID in the path:

```
DELETE /v1/organizations/external_keys/{external_key_id}
```

The response is an `ExternalKeyDeleteResponse` object. Its `type` field is `"external_key_deleted"`, and its `external_key_id` field is a string holding the ID of the deleted External Key. The object also carries a deprecated `id` field with the same value, so read the deleted key's ID from `external_key_id`.